Client, estimate, expense, invoice, payment and recurring template are the six record types for which Claude has a "get" tool in FreshBooks. The tools are named `accounting__get_client`, `accounting__get_estimate`, `accounting__get_expense`, `accounting__get_invoice`, `accounting__get_payment` and `accounting__get_recurring_template`. All six sit in the `accounting` group of tools offered by the FreshBooks connector, a read-only listing in the Claude marketplace.